**Will the turns I keep after summarizing still have valid thinking?**

*I send thinking blocks back to a Claude model with preserved thinking, and I keep the last few turns when I shorten history. Does it matter whether I use API compaction or my own summarizer?*

It matters. With compaction on demand, the beta Claude API feature where you request a server-written summary, kept turns can keep their thinking on models with preserved thinking, provided certain conditions are met. With your own summarizer, the thinking in kept turns fails the prefix check.

Those conditions concern you only if you send thinking blocks back on such a model and you also keep recent turns or compact in the background. Your setup qualifies. An application outside that description can skip them.